An `org:admin` token, the OAuth bearer token for the Workload Identity Federation (WIF) endpoints of the Claude Admin API, comes from one of two routes, and the route determines its permissions. A token obtained from your own interactive login acts as a user. A federated token, obtained by a workload such as a CI job, acts as a service account and is unable to perform every WIF management operation.